Dog owners chat with a Claude-based trainer inside a pet-care app. None of them gets zero data retention (ZDR) from the app, and none uses an Anthropic program such as the Cyber Verification Program through it. The solo developer can't tell whether he has to identify each owner to Anthropic.

On Claude Platform that identification is a user profile, which separates one end customer's requests from the rest. For customers like these, user profiles are required if Anthropic has told the developer that his platform must use them. Two other cases always require profiles, and neither applies here: ZDR from the platform on certain models, and use of an Anthropic program through the platform.

Having heard nothing, or being unsure about one part of the product, he should ask his account team. Without an account team, the place to ask is Anthropic support: https://support.claude.com/en/articles/9015913-how-to-get-support